**Asking for a tool in a `user` message**

A `user` message in the Claude Messages API can name the tool that Claude should call. With `tool_choice` left at `auto`, this serves as an alternative to forced tool use, and `auto` works on every model, including Claude Opus 5.6. In Python:

```python
messages=[{
    "role": "user",
    "content": "What's the weather like in London? Use the get_weather tool in your response.",
}]
```

The request carries no guarantee. Claude might still answer without calling `get_weather`, so the application has to check whether the response contains a `tool_use` block, the content block that represents a tool call.